**Q: So I was poking around the Claude Tag Slack channel data source in the Anthropic Terraform provider and hit a "grid channel" level under the sources. What identifiers does that one actually give me?**

The `slack_grid_channel` level in `anthropic_beta_claude_tag_slack_channel` holds a read-only block called `slack`, which contains Slack's own identifiers for the channel under that other workspace. The block has two strings. `channel_id` is Slack's identifier for the channel and starts with `C` or `G`, such as `C0456EFGH`. `workspace_id` is Slack's identifier for the workspace the channel is in and starts with `T`, such as `T0123ABCD`.

A full path looks like `sources.guest_policy.slack_grid_channel.slack`. This level differs from `slack_channel` and `slack_parent_channel`, which carry `slch_` identifiers, and from `slack_workspace`, which carries an `slws_` identifier. The provider is currently a public beta.